To have a cloud session touch files or execute commands on a personal computer, the user must keep the Claude desktop app open and connected on that same computer. While that holds, according to Anthropic's changelog entry dated November 30, 2026, Claude Code cloud sessions can do both kinds of work locally. Anthropic calls the feature local tools and offers it as a research preview.